**Q: The anthropics/commerce-agents repo can run on the Messages API, the Agent SDK or as an MCP server. I assume all three end up in the same tool-execution code. Correct?**

Correct. Every tool call on every path goes through the executor for the agent's role. The shopping agent uses `ShoppingToolExecutor` in `shopping_agent/executor.py`, and the merchant agent uses `MerchantToolExecutor` in `merchant_agent/executor.py`. Both are built over `BaseToolExecutor`, the shared base in `commerce_common/execution.py`. The Messages API runtime, the Agent SDK toolset and the MCP server each call the same `execute` method. One property of that method matters when you write calling code: `execute` never raises.